`bump-plugin-shas` (anthropics/claude-plugins-community) runs plugin validation inline, before it opens its pull request, and its README explains why. A PR opened with GitHub's default `GITHUB_TOKEN` does not trigger `on: pull_request` workflows, because of GitHub's recursion guard, so such checks would not fire on the bump PR. A GitHub App could work around that limit, but the action does not use one. The bump workflow run itself stands as the CI evidence.